The Claude Plugins API is available to Claude Enterprise organizations only. Two groups cannot use it: Claude Platform (Claude Console) organizations, and organizations that have HIPAA readiness enabled. The restriction covers the API as a whole, so it includes List Plugin Shares (`GET /v1/organizations/plugins/{plugin_id}/shares`), the endpoint that reports the shares given by the owner of a member-owned Plugin.